**Decision guide: valuation choices in Task 3 of the initiating-coverage skill**

Task 3 (Valuation Analysis) belongs to the initiating-coverage skill in the equity-research vertical plugin of Anthropic's GitHub repository anthropics/financial-services. The file `references/task3-valuation.md` lays out its workflow, whose purpose is a comprehensive valuation using discounted cash flow (DCF), comparables and precedent transactions. Several points call for a choice.

**Which terminal value method comes first?** Perpetuity growth is marked as preferred. It grows the final year's unlevered free cash flow (FCF) by a perpetual rate g and divides by the weighted average cost of capital (WACC) less g:

```
Terminal Value = FCF(2029) × (1 + g) / (WACC - g)
```

**What growth rate is acceptable?** The base case uses 2.5%, and the typical range is 2.0-3.0%. The rate should not exceed long-term GDP growth.

**What is the other option?** The exit multiple method is the alternative, and it starts from final-year EBITDA:

```
Terminal Value = EBITDA(2029) × Exit Multiple
```

**Which multiple applies?** The skill uses the current median at which peers trade, and gives 12-15x EBITDA as an example.

**Must only one method be used?** No. The skill allows choosing either method or averaging the two.

**Are precedent transactions always included?** They appear in the output if applicable. The other listed components carry no such condition: the DCF analysis with its sensitivity tables, the comparable companies analysis, the valuation football field, and the price target and recommendation.

**How long should the result be?** The valuation analysis runs 4-6 pages and is accompanied by Excel tabs.